The `note-writer` worker in the Earnings Reviewer managed-agent template (Anthropic's `anthropics/financial-services` repository) produces two files. One is the note, saved as a `.docx` document, and the other is the updated model, saved as an `.xlsx` workbook. Both go into the `./out/` directory, and `<ticker>` in each path stands for the company's ticker:

```
./out/note-<ticker>.docx
./out/model-<ticker>.xlsx
```